`mcpsdk.CommandTransport` connects a Go program to a local MCP server through a command, here `mcp-server`. It is used when the server's tools will go to the beta tool runner in the Claude API's Go SDK. The `mcpsdk` alias refers to `github.com/modelcontextprotocol/go-sdk/mcp`. Create a client, connect with a context `ctx`, and leave the session open until the runner is done:

```go
import mcpsdk "github.com/modelcontextprotocol/go-sdk/mcp"

mcpClient := mcpsdk.NewClient(&mcpsdk.Implementation{Name: "my-app", Version: "1.0.0"}, nil)
session, err := mcpClient.Connect(ctx, &mcpsdk.CommandTransport{Command: exec.Command("mcp-server")}, nil)
if err != nil { log.Fatal(err) }
defer session.Close()
```